**What `ant --transform` does to a response**

In Anthropic's `ant` command-line tool for the Claude API, `--transform` accepts a GJSON path, an expression that picks values out of JSON, and applies it to the response. For a single resource, the path runs on that response. On list endpoints, `ant` evaluates it once per item and not on the envelope, the outer page object that wraps the items. The one exception is `--format raw`, under which the path runs on the whole page.

```sh
ant beta:agents retrieve --agent-id agent_01... --transform name --format json
```